`client.beta.sessions.update()` is the Python SDK method for changing the tools of an idle session in Claude Managed Agents (beta). It takes the session ID and an `agent` dictionary with `tools` and `mcp_servers` arrays, each a full replacement. The example pairs an `mcp_toolset` entry with a server entry, where `mcp_server_name` matches the server's `name`. This call leaves Linear's toolset as the only tools entry:

```python
client.beta.sessions.update(
    session.id,
    agent={
        "tools": [{"type": "mcp_toolset", "mcp_server_name": "linear"}],
        "mcp_servers": [{"type": "url", "name": "linear", "url": "https://mcp.linear.app/sse"}],
    },
)
```